**How to pick a Canva connector tool for finding, importing or exporting a design**

The Canva connector in the Claude marketplace on claude.com is described as a way to "search, create, autofill, and export Canva designs" from Claude. It works through tools, which are named operations that Claude can call once the connector has been added. The steps below match three common jobs to the tool names that cover them.

**Step 1: Locate and read the design.** Six tools deal with finding and reading. Two of them have general names, `search` and `fetch`. The other four carry the word "design": `search-designs`, `get-design`, `get-design-pages` and `get-design-content`. A user who wants to look up last month's event poster in Canva and see what it contains is working in this group.

**Step 2: Bring in a design that lives at a URL.** When the material to be worked on sits at a web address, the relevant tool is `import-design-from-url`. Its companion, `get-design-import-from-url-status`, checks the status of that import.

**Step 3: Take the design out of Canva.** Export has three tools, one more than import. `export-design` is named for the export itself, `get-export-formats` for the formats, and `get-design-export-status` for the state of the export.

These three jobs together account for eleven tool names: six for finding and reading, two for importing and three for exporting.